A test engineer for a travel website wants to give Claude browser actions through the Messages API, but with a few of them switched off. He expects to list clicking, closing tabs and the rest as separate named tools.

A toolset replaces that list. `BrowserToolset20260801` is a single `tools[]` entry that carries no `name` and declares the browser tool family. `ComputerToolset20260801` works the same way for the computer tool family: one entry, no `name`. The individual actions are the family's members, such as `close_tab` for the browser or `screenshot` for the computer. To switch some off, he disables them through the entry's `configs` field. The model is then served the family's tool with those disabled members removed from its schema. His request needs one `tools[]` entry for the browser family, with no `name` on it.